Twice a week, the developer of a greenhouse-monitoring agent copies the agent's notes into a dated folder, in case a bad edit wipes out the watering schedule. Any edit made between two copies leaves no trace in the folder.

The agent runs on Claude Managed Agents (beta) and keeps those notes as memories, which are text documents inside a memory store, the workspace-scoped storage that survives across sessions. The platform already keeps the history. Each mutation of a memory is recorded as a memory version, an immutable snapshot whose ID starts with `memver_`. These versions are the audit and rollback surface for the store.

```http
GET /v1/memory_stores/{memory_store_id}/memory_versions
x-api-key: <key>
anthropic-version: 2026-10-21
anthropic-beta: agent-memory-2026-07-22
```

Memory store requests take the `agent-memory-2026-07-22` beta header in place of `managed-agents-2026-04-01`. A request that carries both returns a 400.